Knowing that a Claude model supports higher output speed does not settle whether your platform offers it, because no supported model is listed on all platforms. Claude Opus 5.6, for example, is absent from the Claude API's list. Five models are covered in total. Four of them (Claude Opus 5.5, Claude Opus 5.6, Claude Mythos 5.2 and Claude Fable 5.2) carry the status available where they appear, and the fifth, Claude Opus 5, carries research preview. The feature in question is fast mode.